A laundromat chain's support bot relies on two things to know that its bucket works: Anthropic's alerts, and the health value that Anthropic reports for the bucket. The developer assumes that each covers the other's gaps.

One failure slips past both. Anthropic checks customer-owned storage once a day. If writes fail and work again between two checks, the organization webhook events (beta, Claude API) `external_storage.failed` and `external_storage.recovered` might both be missed, and `status.healthy` stays unchanged.

The events shouldn't be the only signal, so add two more:

* **Watch the bucket.** Confirm that objects arrive in it while you send requests. This is the signal that can show a short failure between checks.
* **Catch up on missed events** at a regular interval, such as once a day. Anthropic doesn't tell you when it drops an event, disables an endpoint, or skips an event for a disabled one.